Suppose the click fails in a `left_click`, `type`, `key` turn from Claude's browser use tool. The click's `tool_result` carries your description of the error. The `type` and `key` calls are not run, but each still gets a result with `is_error: true` and exactly `Not executed: an earlier action in this turn failed.` Developers porting an executor (the application code that runs tool calls) from the computer use tool can keep the rest of that batch contract, changing only this wording and what a successful result's `content` holds. Stopping and answering this way is the halt rule for batch actions in `browser_toolset_20260801`.